Code that assumes one row per project will break on some reports from the Usage and Cost Analytics API on Claude Platform (project and project tag reports, beta header `analytics-usage-cost-2026-08-24`). When several rows agree on both the project ID and the tag value, they differ in something else: either the period they cover or another dimension that the request groups by. This is normal behavior. The split by period comes from the `time_bucket_width` parameter, named `TimeBucketWidth` in C# and Go and `timeBucketWidth` in Java and PHP.